**Q: Which token numbers should my eval runner save for each case, and where do I get them when calling the Claude API?**

Take them from the `usage` block of the API response, and store four counts on every row: input tokens, output tokens, cache-read tokens and cache-write tokens. The last two are tokens read from and written to the prompt cache, and you need them to price the row at cache rates. Do not derive counts from string length. Such estimates are off by enough to reverse a cost comparison, so the variant that looks cheaper in your table could be the more expensive one. Recording the API's own counts removes that error.